# Questions administrators ask about Claude Desktop on 3P with Amazon Bedrock

**Which AWS permissions do users need for in-app AWS sign-in?**
In-app AWS sign-in sends users through IAM Identity Center inside the app, and they receive the permission set named in `inferenceBedrockSsoRoleName`. For Bedrock, that set needs `bedrock:InvokeModel*`. Claude Platform on AWS calls for three permissions: `aws-external-anthropic:CreateInference`, `sts:GetWebIdentityToken` and `sts:TagGetWebIdentityToken`.

**Will the app find our Claude models by itself?**
It will with a bearer token or a credential helper (an executable that prints a Bedrock bearer token), provided that `inferenceModels` is unset. In-app AWS sign-in and the remaining credential types need `inferenceModels` filled with inference-profile IDs, for example `us.anthropic.claude-sonnet-5`.

**Why did a new session start on a `global.` profile?**
When no `inferenceModels` list exists, any Claude inference profile that the account lists can appear in the model picker. That includes `global.` profiles, and a new session can start on one.

**Where does AWS handle a `global.` request?**
Any commercial AWS Region can process a request to a `global.` profile.

**We listed an ARN in `inferenceModels`. How do we get `maxEffort` and `defaultModelEffort` to apply?**
For an application-inference-profile ARN or a provisioned-throughput ARN, set `behavesAs` to the Claude model behind it. Both effort settings then apply to that model.

**Does `behavesAs` change anything else?**
Yes. Sessions on the ARN also assume the context window of the Claude model that `behavesAs` names.